**What the return value of SDKAuth means**

`SDKAuth` is the Zoom Windows Meeting SDK call that submits a JWT (JSON Web Token) for authentication. A return value of `SDKERR_SUCCESS` shows only that the call was made, not that the app is authenticated. The real result comes later through the `onAuthenticationReturn` callback, and the app has to wait for it. The example in the Zoom plugin for Claude reflects this in the message that it prints after a successful return:

```cpp
std::cout << "SDKAuth called successfully, waiting for callback..." << std::endl;
```